A single handler named "on tool" covers everything in a ski resort's guest-services bot. It was written to approve risky actions, and it now has to cope with a lift-status lookup that the team added as its own tool.

Runtime code for Claude Managed Agents, the service in which Anthropic runs the agent loop and each run is a session, needs two separate branches for tool events:

- A tool-use event whose `evaluated_permission` is `ask` is a permission question. The client answers it with `user.tool_confirmation` when the event arrives, since a paused call waits indefinitely and, without async tools, blocks new messages.
- An `agent.custom_tool_use` event is a call to a custom tool, such as the lift-status lookup. Each one is handled as a custom tool call.

The resort's developer keeps the approval logic for the first case and adds a second branch, matched on `agent.custom_tool_use`, for the lookup.